`/litigation-legal:matter-workspace` is the command for managing matter workspaces (separate contexts per client or engagement) in Anthropic's litigation-legal plugin. Its skill file declares this argument hint:

```
argument-hint: "<new | list | switch | close | none> [slug]"
```

The first argument is a subcommand and the second is an optional slug, the short name of a matter. The skill instructs Claude to dispatch on the first token of `$ARGUMENTS`.